Claude Console turns on Cyber Verification Program (CVP) access per workspace, and an organization admin does the setup after approval. The admin signs in and either creates a workspace or picks an existing one, which can't be the default workspace. Only users who should get the advanced cyber capabilities are added to it. The admin then opens the Programs page, selects the card for the tier, such as "Defense Access," and turns on the **Access** switch for that workspace in the **Workspaces** table.